**The desktop extension allowlist**

The desktop extension allowlist is the control through which organization owners decide which desktop extensions their users have access to. Owners can also upload custom extensions to their organization. Desktop extensions are the installable packages that run Model Context Protocol (MCP) servers locally on a user's machine for Claude Desktop.